**A one-hour course on unsupervised Claude Code work**

With roughly an hour to spare, a developer can complete a short course on running Claude Code hands-off and checking the results. That hour is split across 9 lessons, there is a single quiz, and finishing earns a completion badge. The course with this format is Claude Code in Action, offered on Claude Academy.